Tiago Herrera, an on-call engineer, saw two kinds of errors in his logs one night: a run of 429 responses and a few 529 responses from the Claude API. He wondered which of them would show up as lost uptime on the Claude status page.

Under the request-based measurement Anthropic announced on December 11, 2026, which calculates uptime from the share of requests that succeed, the split follows the error class. Server errors count as failures, and that includes 529. Client errors, the 4xx range, are excluded, and that exclusion includes 429. So Tiago's 529 responses belong to the kind that lowers the reported uptime, while his 429 responses do not count against it. To compare his own logs with the status page, he should filter out the 4xx responses first.